**Q: I have `model` in my Claude Code settings and `ANTHROPIC_MODEL` in my environment. Which wins? Is there one rule for all such pairs?**

`ANTHROPIC_MODEL` wins over the setting. Claude Code reads that environment variable first and falls back to the `model` setting only when the variable is unset. The pair `CLAUDE_CODE_AUTO_CONNECT_IDE` and `autoConnectIde` works the same way: the variable comes first, and the setting is used only if the variable is unset.

There is no single rule, though. For behaviors that have both an environment variable and a dedicated settings key, the one Claude Code reads first differs per key, so check the order for the specific pair you're setting. Note also that the `--model` flag and the `/model` command override `ANTHROPIC_MODEL`.